After the poller yields a claimed item, a Python webhook handler for self-hosted Claude Managed Agents workers (beta) still has to run it. The handler builds a worker for the working directory, then tells it which work item and session to process, which environment they belong to, and which key and per-session secret to use. All of that goes into one awaited `handle_item()` call:

```python
worker = client.beta.environments.work.worker(workdir="/workspace")
await worker.handle_item(
    work_id=work.id,
    environment_id=environment_id,
    session_id=work.data.id,
    environment_key=environment_key,
    work_secret=work.secret,
)
```